**Three hosts, three renewals: MCP tunnels without a setup-issued certificate**

Take a Claude Enterprise MCP tunnel served by three Docker Compose hosts. In one configuration, renewal is carried out on all three machines, each in its own right. In the other, only the first host renews, and the result is copied to the remaining two. The per-host approach applies when you issue the server certificate yourself instead of having setup issue it.